**The `/plugin` command in Claude Code**

`/plugin` is the Claude Code command for browsing available plugins and installing one in a single step. Plugins are the form in which skills get bundled and shared; a skill is a reusable prompt defined in a `SKILL.md` file and run by typing its name as a slash command.

```
/plugin
```

Run it before you build a command of your own. If you are about to write a `/deploy` command, for instance, a few minutes of scrolling may show that it already exists.